Every time Marco, a hedge fund analyst, compares two companies, he keeps one window open on a data provider's site and another on his analysis, and he copies figures across by hand. He loses his place and occasionally pastes the wrong quarter. Claude for Financial Services removes that back-and-forth through Connectors, which are integrations that link Claude directly to financial data providers. Two providers are available this way: Daloopa, which supplies public company financial data, and Morningstar, which supplies investment research and ratings. With the Daloopa or Morningstar Connector set up, Marco can pull the financial data straight into the analysis he is doing with Claude, without switching between platforms.